**Q: I've got Canva Pro and my templates have pretty obvious names. Can't Claude just pick the right one for my feed posts and get on with it?**

It is told not to. According to the social-content-engine skill in Anthropic's small-business plugin, Canva Pro/Teams users have no brand-template API access, so choosing by name would be a guess. A wrong guess produces designs in the wrong colors or fonts, which the owner then has to redo manually in Canva. In the skill's example, Claude picks "Square Post - Blue" and makes 8 blue designs for a green brand. The skill instead has Claude list candidate templates from the owner's Canva library and ask, "Which one should I use?"